While moving a code-migration agent onto Managed Agents on Claude Platform, an engineer hunts for the switch that stops repeated context from being reprocessed at full price. Her earlier Messages API version needed a `cache_control` field for that.

No opt-in is needed here. Prompt caching, the reuse of already processed prompt prefixes, is always on in Managed Agents, whereas the Messages API requires opting in. Cache entries in Managed Agents use a 5-minute lifetime by default. To see what caching is doing for the agent, she can look at the session's usage, where both cache reads and cache writes show up.

Prompt caching in Managed Agents is in beta, for all models, on the Claude API, Claude Platform on AWS, and Claude Models on Google Cloud (Anthropic managed).